Vantage, Harness, CloudZero and Tempo are partner integrations that focus on the cost side of Claude API usage. Vantage is a FinOps platform for LLM cost and usage observability. Harness is a FinOps platform for cloud and AI cost management. CloudZero is a cloud intelligence platform for tracking and forecasting costs. Tempo attributes usage and cost to Jira work items.